"No searchable history available" is what the recurrence check reports, in place of silence, when the quality document library cannot be reached. A missing ERP connection, whether NetSuite or Infor M3, gets similarly explicit treatment: Claude draws demand figures and the vendor list from documents or requests them, and the sourcing package states which route was used. Both behaviours are specified by `supplier-escape-to-alternate-source`, the Claude for Manufacturing skill for sourcing around a supplier that caused a defect.